Relevance, recent changes and source quality are the three things checked when Ahrefs backlinks and referring domains are audited with the Ahrefs Skills - Automations.app plugin from the Claude marketplace. Of the plugin's twelve read-only Agent Skills for Ahrefs SEO research, the one that carries out this audit is `ahrefs-backlink-audit`.